A QA engineer named Wen installed a Claude Code add-on that approves or rejects Claude's actions. During a session in plan mode, she notices that it still rejects a file edit it dislikes, yet its approvals of other edits accomplish nothing.

The add-on is a mod that handles the `tool.check` event, and plan mode treats its two answers differently. The mod can't approve a file edit or another call that isn't read-only, such as a shell command that writes. It can still block such a call.

Replacing the mod with a hook wouldn't help. A `PreToolUse` hook's `"allow"` also has no effect on those calls in plan mode, apart from `ExitPlanMode`.

Wen has two ways to lift this limit on hook and mod approvals: approve the plan, or switch to another permission mode.